Before his team writes any code, a UX designer at an events company wants to click around the ready-made Zoom video interface and judge whether it suits their product. He asks whether a working version exists that he can open in a browser.

Two do. The Zoom Video SDK UI Toolkit, the pre-built, low-code video chat UI powered by Zoom Video SDK, has a pair of live demos, listed in the Zoom plugin's reference in Anthropic's knowledge-work-plugins repository. They are distinguished by whether they run with SharedArrayBuffer:

- With SharedArrayBuffer: https://videosdk.dev/uitoolkit/
- Without SharedArrayBuffer: https://videosdk.dev/uitoolkit-no-sab/

The addresses are easy to tell apart, since the second one ends in `uitoolkit-no-sab/`. The designer can open either address to see the toolkit running, or visit both to look at it in each configuration.